**Q: I assumed `~/.claude` only contains the settings and instructions I wrote myself. Is that right, and is anything else in there encrypted?**

That's only part of it. Alongside the configuration you author, Claude Code uses `~/.claude` to store data it writes during your sessions, and those files are plaintext.

The transcripts matter most here. Whatever passes through a tool ends up in a transcript on disk. If Claude reads a file, the file's contents are recorded. If it runs a command, the output is recorded. Text that you paste is written there too. So treat `~/.claude` as a directory that contains readable copies of material from your sessions, in addition to your own config files.